**Q: Ugh, my Flutter app dies while starting up the Zoom Video SDK and there's no useful error text at all. How am I supposed to see what went wrong?**

Catch the failure as a `PlatformException` and show what it carries. The Flutter setup guide in the Zoom plugin's Video SDK skill (a partner-built Claude plugin in Anthropic's knowledge-work-plugins repository) covers this case. When initialization fails without a clear error string, it advises wrapping the `initSdk` call in `PlatformException` handling and surfacing three values in your UI logs: `code`, `message` and `details`.

This is the call to wrap, where `zoom` is your `ZoomVideoSdk()` instance:

```dart
await zoom.initSdk(InitConfig(
  domain: 'zoom.us',
  enableLog: true,
));
```